`inMeeting` is the primary and most common running context in the Zoom Apps SDK, where a running context names the Zoom client surface that a Zoom App is loaded in. In this context the app appears as a sidebar panel during a meeting. The partner-built Zoom plugin in Anthropic's knowledge-work-plugins repository lists what is available there: all meeting APIs, sharing, invitations, breakout rooms and recording.